**Design note: one event loop, with or without the tool runner (Claude Managed Agents, Python SDK)**

Our client follows a session by opening `client.beta.sessions.events.stream(session_id=session.id)` in a `with` statement, iterating the SSE stream and dispatching on `event.type`. Two branches matter for this note:

```python
with client.beta.sessions.events.stream(session_id=session.id) as stream:
    for event in stream:
        if event.type == "agent.message":
            for block in event.content:
                if block.type == "text":
                    print(block.text, end="", flush=True)
        elif event.type == "agent.custom_tool_use":
            print(event.name, event.input)
```

The first prints the text blocks found in an `agent.message` event's `content`. The second sees a custom tool invocation with its name and input. Whether that tool gets run depends on the event's `evaluated_permission`.

**Change.** Execution moves to the SDK's session tool runner. Each tool becomes an async function decorated with `@beta_async_tool` (imported from `anthropic` along with `AsyncAnthropic`) and carries the same name as the agent's custom tool, such as `async def run_tests(test_path: str) -> str`.

**Effect on the loop.** It is ported to the async client as a coroutine named `follow_session`. The message branch stays. Custom tool events join the branch that confirms calls where `evaluated_permission == "ask"`, and the loop no longer executes them, since the runner does.

**Wiring.**

```python
client = AsyncAnthropic()
runner = client.beta.sessions.events.tool_runner(session.id, tools=[run_tests], max_idle=None)
async with asyncio.TaskGroup() as group:
    running = group.create_task(runner.until_done())
    await follow_session(client)
    running.cancel()
```

The runner works as a background task while `follow_session` is awaited, and it is cancelled afterward. Using `asyncio.TaskGroup` sets our minimum interpreter at Python 3.11.